**Q: Do I have to define a "done" tool so my Claude agent knows when to quit and show the user an answer?**

No extra tool is involved. Each Claude API response has a `stop_reason` field, and the value `"tool_use"` means Claude is waiting for a tool result. Make that the loop condition, and the loop ends as soon as Claude stops asking for tools. The last `response` is then the one to read the answer from. With the Anthropic Python SDK:

```python
while response.stop_reason == "tool_use":
    ...  # run tools, append to messages, reassign response

final_text = next(block for block in response.content if block.type == "text")
print(final_text.text)
```

`response.content` is a list of content blocks, so the `next(...)` expression finds the first block of type `text`. That block's `.text` attribute is the string to show the user.